**Q: Every web search my subagent runs prints twice in my Managed Agents log viewer. Is the tool actually executing twice?**

The duplicate most likely comes from reading the same call on two streams. In a Claude Managed Agents multiagent session (beta header `managed-agents-2026-04-01`), an `agent.tool_use` event from a child thread is cross-posted to the session-level stream. If you also watch each child's own thread stream, you display it once there and once on the session stream.

A cross-posted event carries `session_thread_id`, so filter on that field in the session-level loop and let the child's watcher show the call. In Python:

```python
for ev in stream:  # session-level stream
    if ev.type == "agent.tool_use" and not ev.session_thread_id:
        print(f"[coordinator: {ev.name}]")
```

With that condition, the session loop prints only the coordinator's own tool calls.